**Q: Cost and prerequisites for hooking Taokeh up to Claude?**

You need a Taokeh account, available at taokeh.my. Taokeh is accounting software for Malaysian small businesses, and its Claude connector is an add-on priced at RM29/month. The connector is included in the 14-day free trial, so it can be tried during that period. Connecting involves an OAuth sign-in, where a consent screen names the company and the access being given before anything is granted. The RM29/month figure is the price that Taokeh's listing in the Claude marketplace gives for the connector add-on.